**I'm writing a parser for the Claude API call that lists a vault's credentials. What comes back at the top level, and in what order?**

The response from the beta List Credentials endpoint (`GET /v1/vaults/{vault_id}/credentials`) has two top-level fields. The first, `data`, is an array of `BetaManagedAgentsCredential` objects holding the credentials on the current page, ordered newest first. The second, `next_page`, is a pagination token for the following page, for example `"page_MjAyNS0wNS0xNFQwMDowMDowMFo="`, and it is null when there are no more results. Both fields are typed as optional, and `next_page` is a string or null, so let your parser accept those cases. To continue through the list, send the `next_page` token as the `page` query parameter on the next request.